Claude Opus 5.5 and Claude Sonnet 5.5 both save money over their predecessors, and the size of the saving depends on the work. Moving from Claude Opus 5 to Claude Opus 5.5 saves 78% per solved task on Anthropic's SWE-bench Pro coding subset and 40% on typical workloads. Moving from Claude Sonnet 5 to Claude Sonnet 5.5 saves 87% per solved task on that same subset and up to 30% for most work.